**Q: How much detail do scheduled prompts for claude-tag-oncall need?**

Very little. The claude-tag-oncall README says routine prompts can be short because the plugin's skills fill in the detail. One of its examples runs the handoff, the report made when the oncall rotation changes, and posts it in a new thread:

```
Every <rotation change, e.g. Monday 09:00 <timezone>>, run the oncall
handoff for this channel's rotation and post the report in a new thread.
```

Another example sets up a weekday sweep of alerts that went unanswered:

```
Each weekday morning, list alerts in this channel from the last 24 hours that nobody replied to,
with a one-line triage each.
```

In the first prompt, the angle brackets mark where the team's own rotation time and timezone go.